Membership in the Claude Community Ambassadors program, Anthropic's program for leaders of local Claude communities, is ongoing, subject to a condition: the Ambassador keeps hosting events and stays engaged. An Ambassador whose circumstances change can step away from the program. That person can then reapply when they are ready to return.